`user.message` is the event type that carries a user's message into a Claude Managed Agents session. Its `content` is an array of blocks, such as a `text` block. The Ruby SDK delivers it through `client.beta.sessions.events.send_`, which takes the session ID and an `events:` array. The method name ends in an underscore so that it does not shadow `Kernel#send`. The session's event stream should be open before this call is made.

```ruby
client.beta.sessions.events.send_(
  session.id,
  events: [{
    type: "user.message",
    content: [{type: "text", text: "Review the auth module"}]
  }]
)
```